**Q: I'm getting "file not found" on a path built from `${CLAUDE_PLUGIN_ROOT}` in my Claude Code plugin command. I assume that can only mean the file is missing?**

A missing file is one of three possible causes. The command-development reference in Anthropic's plugin-dev plugin (GitHub repository anthropics/claude-plugins-official) gives three things to verify. Confirm that the file exists in the plugin directory. Then check that the path is correct relative to the plugin root, the directory that `${CLAUDE_PLUGIN_ROOT}` resolves to. Finally, make sure the file permissions allow reading or execution. For the first check, the same reference shows an existence test that a command can run when its frontmatter includes `allowed-tools: Bash(test:*), Read`:

```markdown
!`test -f ${CLAUDE_PLUGIN_ROOT}/config.json && echo "exists" || echo "missing"`
```